**How long the work took: time figures from T-Mobile's Claude deployment**

T-Mobile, a company with more than 140 million customers, was described in Anthropic's December 17, 2026 article as modernizing its technology, moving more engineering in-house, and asking Claude to help design, build, test, and improve its software. The article reports several time figures, and each one applies to a specific kind of work.

**About one day instead of about three.** Engineers on NexCode, T-Mobile's in-house AI development platform that uses Claude, accelerated screen and analytics development by 3x. The figure is stated for those two kinds of development.

**A single weekend.** In one case, T-Mobile used Claude to map one of its most complex systems in that span and to propose fixes for problems customers had recently run into.

**A few months.** This is how long T-Mobile took to bring T-Mix to life, with Claude helping its engineers work across complex systems. T-Mix, which launched nationwide on November 5, gives customers more freedom to personalize wireless plans and select the benefits they care about most.

**Less than half the earlier time.** MIRA, T-Mobile's Claude-powered system for investigating customer issues, cut the time needed to find a root cause by more than half for straightforward API failures. The article adds an effect that carries no number: lower investigation effort lets engineers take on more issues, including those that touch only a small number of people and could otherwise be hard to diagnose or prioritize.